`recordsAddedToSep` is a send metric described in the manager-report skill of the partner-built Common Room plugin. According to the skill, it counts the contacts sent to each destination, and a send is counted whether it succeeded or not. Any query that uses it as the metric must include `sepDestination` in its grouping:

```
groupBy: ["sepDestination"]
```

Because failed attempts are included, the number reflects attempts and should not be read as successful deliveries.